`grant_type` and `assertion` are two of the four required fields in the JSON body that Workload Identity Federation on Claude Platform sends to `POST /v1/oauth/token`. The value of `grant_type` is always `urn:ietf:params:oauth:grant-type:jwt-bearer`, which identifies the RFC 7523 `jwt-bearer` grant. The `assertion` field carries the OIDC JWT issued by the workload's identity provider. The remaining required fields are `federation_rule_id` and `organization_id`.

```json
{
  "grant_type": "urn:ietf:params:oauth:grant-type:jwt-bearer",
  "assertion": "eyJhbGciOiJSUzI1NiIs...",
  "federation_rule_id": "fdrl_...",
  "organization_id": "<organization UUID>"
}
```